Two volunteers maintain the membership website of a cycling club. Their review setup is a script that sends each diff to Claude Sonnet 5 and prints the answer. One of them found the recommended coverage prompt and hesitated, since it refers to a later check that their script doesn't have:

```text
Report every issue you find, including ones you are uncertain about or consider low-severity. Do not filter for importance or confidence at this stage - a separate verification step will do that. Your goal here is coverage: it is better to surface a finding that later gets filtered out than to silently drop a real bug. For each finding, include your confidence level and an estimated severity so a downstream filter can rank them.
```

They can paste it in as written. With Claude Sonnet 5, the prompt is usable even when no second step actually exists. Building one later is still worth considering, because taking confidence filtering out of the step where bugs are found often helps. Until then, the volunteers get a confidence level and a severity estimate on each finding to read for themselves.